In the back closet of a community radio station sits one old server that the volunteers installed themselves. A developer wants it to send show notes to Claude for tidying, and he has heard that short-lived tokens would spare him from managing a secret. Nothing on this machine, however, gives his code signed proof of what it is.

That rules out Workload Identity Federation, the Claude Platform method that lets CI jobs, servers, and clusters call the Claude API with short-lived tokens. It needs an identity provider, such as GitHub Actions, AWS, Google Cloud, or Kubernetes, to give the workload a signed token, often called an OIDC token.

When the host supplies no such token, the credential to use is a Developer API key. He creates this secret and sends it with each request to the Claude API. The Claude Console calls it an "API key".